The Claude Tag error "request blocked: this Google credential only works for requests to Google API hosts" (HTTP 403) has two possible resolutions, depending on what Claude was trying to reach. When the target is a Google API, check the host that Claude used, since the federated Google Cloud credential goes only to `googleapis.com`, its subdomains, and subdomains of `clients6.google.com`. When the target isn't a Google API, the request needs a different connection.